**`/proc/self/mem` writes by Claude Code in Claude Desktop SSH remote sessions**

`/proc/self/mem` is a path that Claude Code can write to, for its own process, as it starts on a Linux host or in WSL. The write clears the inference credential from Claude Code's environment. It can happen with Claude Desktop 19.28495.1 or later together with Claude Code 2.1.345 or later. Some endpoint security tools report this write. When a tool refuses it, the session starts anyway.